`out var ok` and `out var failed` are the variables that the `TryPick` methods fill when C# code examines a Claude message batch result. Each method call serves as an `if` condition in the Anthropic C# SDK. After `TryPickSucceeded` matches, `ok.Message` is the response. After `TryPickErrored` matches, `failed.Error.Error.Type.Raw()` gives the error type.

```csharp
if (item.Result.TryPickSucceeded(out var ok))
{
    var response = ok.Message;
}
else if (item.Result.TryPickErrored(out var failed))
{
    var errorType = failed.Error.Error.Type.Raw();
}
```